The code-modernization plugin's live progress pane has been run on Claude Code 2.1.280. Its tests run on the test kit that comes with the engine itself:

```sh
claude plugin test .
```

The plugin's hooks README adds a warning: the hooks behind the pane are written against a feature that may change between releases. That feature is Claude Code's function hooks, which are in early access.